**Cloud Identity federation steps for Claude Desktop on 3P**

Federation through Cloud Identity connects Claude Desktop on 3P's in-app Google sign-in, used with Google Cloud's Agent Platform (formerly Vertex AI), to a third-party identity provider (IdP). In the Google Admin console, the administrator sets up SSO with a third-party IdP and assigns the SSO profile to the organizational unit that holds the Claude Desktop users. Those users must also be provisioned into Cloud Identity so that IAM grants resolve. Provisioning can run through SCIM from the IdP or through Google Cloud Directory Sync.